`mcpdo connections/use <name>` marks the named connection as the most recently used one, and it sends nothing to the Model Context Protocol (MCP) server. In the experimental `mcpdo` client, the most recently used connection is where commands without a connection name go. That fallback applies on an interactive TTY, or elsewhere when `MCP_ALLOW_DEFAULT_CONNECTION=1` is set.

```bash
mcpdo connections/use my-server
```